The Alpha Vantage MCP Server, available in the Claude marketplace, includes features aimed at market positioning and sentiment analysis. It scores news sentiment ticker by ticker. On the derivatives side, it analyzes options chains, put-call ratios and the ratio of trading volume to open interest.